A developer building a data-migration assistant notices that the chat window goes silent. Claude starts a long export, pauses for it, and the user sees no comment in between, although the app prints every `text` block.

The app uses async tools on the Claude Messages API, where a slow tool call is answered with `status: "running"` and its result is sent later. Claude calls a tool named `wait` when it has nothing else to do or say until a result arrives. On some Claude models, text written before a tool call, including `wait`, can come back as a `thinking` block. At the default `thinking.display` setting on those models, the block is empty, so there is nothing to print.

The developer should check whether the model in use is one of these and review its `thinking.display` setting. For reports that must reach the user, a tool that sends the user a message makes delivery more likely.